**Q: Same bare entry, only a model name, and that model lacks fast mode. Server-side fallback works; the SDK middleware errors. Bug?**

A: That is expected behavior, because the two fallback methods read a missing `speed` differently when the original Claude API request has `speed: "fast"`. Server-side fallback uses fast speed only where it's available, so on a model with no fast mode the attempt runs at standard speed. Client-side fallback, done by the SDK's refusal fallback middleware, retries at `"fast"` when the entry omits `speed`, and a model with no fast mode returns a 400 error. To fix the middleware side, give each entry a null speed, for example `{"model": model, "speed": None}` in Python, which removes `speed` from the retry.